**Q: I've always assumed the Anthropic Ruby SDK only gives me a generic error, so I pick failures apart by hand. Is there anything more structured?**

There has been since version 2.5.0 of the Anthropic Ruby SDK, released on 2026-11-04. That release added error classes for HTTP statuses and for API error codes, so failures can be told apart by class. It also added three methods to `APIStatusError`: `#api_message`, `#error_code` and `#details`. On the API side, 2.5.0 brought error details types and new error type values.

If you are on a release older than 2.5.0, upgrade first. Then you can replace the hand-written parsing with the error classes and those three methods.